`"reason_code": "high_risk"` on a Claude Managed Agents event says that the server, applying the `auto` permission policy, evaluated the tool call as high-risk and denied it. The code appears inside `evaluation.evaluated_permission`, and the event's top-level `evaluated_permission` reads `"deny"`. A complete `agent.tool_use` event for such a denial, here a `bash` command, looks like this:

```json
{
  "type": "agent.tool_use",
  "id": "sevt_01pqr...",
  "name": "bash",
  "input": { "command": "rm -rf /workspace/reports" },
  "evaluated_permission": "deny",
  "evaluation": {
    "type": "auto",
    "evaluated_permission": { "type": "deny", "reason_code": "high_risk" }
  },
  "processed_at": "2026-03-25T14:05:12Z"
}
```